**My keep-alive gets rejected on Claude Fable 5.2. I copied the last streamed request and only zeroed `max_tokens`.**

The copied streaming flag is the culprit. This pair is a rejected combination on the Claude API:

```json
"stream": true,
"max_tokens": 0
```

Send the keep-alive, the repeat request that refreshes a prompt cache entry's timer, with `stream` off. You lose nothing by doing so. Streaming is a transport option and forms no part of the cached prefix, so the non-streamed request still matches the entry that your streamed request wrote or read. Only this one request needs the change; your user-facing calls can go on streaming.

If the rejection persists, check for structured outputs (`output_config.format`), which also can't be combined with `max_tokens: 0`.